**Q: Concrete before-and-after for Claude connectors?**

Anthropic offered one using Linear when it announced the Claude connectors directory on July 14, 2025. Without a connected tool, you might ask Claude to "write release notes for our latest features" and get back a helpful template. After connecting Claude to Linear, you could instead ask it to "write release notes for our latest sprint from Linear." In Anthropic's illustration, Claude then pulls your actual Linear tickets and generates professional release notes that are ready to publish. The difference between the two results comes from the connector, the link that lets Claude reach the tickets in Linear.